**Q: We'd like to try the oncall-kit's triage without Claude's diagnoses showing up in live alert threads yet. Is there a trial mode?**

There is, and Anthropic's oncall-kit calls it the shadow period. The alert-watch routine, routine 2 in `templates/routines.md`, normally tells Claude to run the triage skill on a new alert and post the diagnosis in that alert's thread. For the shadow period, you edit the wording of the prompt: change "post ... in its thread" to "post ... in {{#review-channel}}", where the placeholder stands for your review channel.

Diagnoses then land in the review channel, and the team grades them daily per `eval/replay.md`. The kit also ties installation order to this stage: read-only routines go first, and paging goes last, after the shadow period.